Three unfamiliar error names show up in the logs of a knitting-pattern assistant over one quarter, all mentioning a key, and the developer wants a short legend for the dashboard.

They are the Messages API errors for a customer-managed encryption key (CMEK) on Claude Platform, a key that lives in the organization's own key management service (KMS). Three names map to two meanings:

* `cmek_key_disabled`: the KMS refuses Anthropic.
* `cmek_key_network_blocked`: the KMS refuses Anthropic. Despite the word "network," this counts as a refusal.
* `cmek_key_unreachable`: Anthropic can't reach the KMS.

An error describes the workspace in which the request ran. The legend should also warn that a successful request isn't final proof, since the key may have stopped working less than an hour ago. All three errors deserve alerts alongside the `external_key.failed` organization webhook event (beta).